**An API key points to a workspace ID that isn't listed**

During an API key audit of a Claude Console organization, a workspace-scoped key may carry a `scope.workspace_id` that matches none of the workspaces the script fetched. That unmatched ID is the default workspace. The gap exists because the Admin API leaves the default workspace out of `client.beta.organization.workspaces.list()`, the method provided by the Anthropic Python SDK from version 1.1.0 for clients with an admin credential. A dictionary lookup with a fallback handles it for a workspace-scoped `key`.

```python
names = {w.id: w.name for w in client.beta.organization.workspaces.list(limit=1000)}
print(key.name, names.get(key.scope.workspace_id, "Default"))
```